Outside counsel has just told a product lawyer that a proposed rule does not reach her company's business, so no comment will go in. She wants that conclusion and its reason on record. The regulatory-legal plugin in Anthropic's claude-for-legal repository handles this through its `comments` skill, using the `--decide` argument with the ID of the tracked item:

```
/regulatory-legal:comments --decide CMT-001
Decision: [filing / not-filing / waived]
Rationale: "[brief — e.g., 'Rule doesn't apply to our model' or 'Filing comment on Section 3']"
```

There are three possible decisions: filing, not-filing and waived. Each comes with a brief rationale. She would enter not-filing with a reason such as "Rule doesn't apply to our model". Logging the decision updates the tracker, whose default view lists recently decided items with their rationale.